`scope` is an optional string argument that sets the visibility of an environment declared with `anthropic_beta_environment` in the Anthropic Terraform provider. The value "organization" makes the environment visible to all accounts, while "account" restricts visibility to the owning account. If `scope` is not specified, the default depends on the organization type. API organizations support only "organization", and "account" is rejected for them.

```terraform
scope = "organization"
```